A fleet-maintenance product keeps staging resources in a separate Claude Console workspace. Its engineer has automated credentials ready for reaching a private MCP server, with the issuer and rule both in place, and wants to know what changes because staging isn't the organization's default workspace.

For MCP tunnels on Claude Platform (research preview, access by request) using programmatic access, the Tunnels API authorizes against the workspace memberships of the federation rule's service account. The federation rule is the Workload Identity Federation rule with the `workspace:manage_tunnels` scope. A tunnel created outside the organization's default workspace therefore needs two extra steps.

First, add the rule's service account to that workspace. Second, pass the workspace ID at deploy time. With Helm, the setting is `api.wif.workspaceId`. With Docker Compose, it is `ANTHROPIC_WORKSPACE_ID`. The engineer adds the account to staging and supplies the staging workspace's ID under whichever setting matches the deployment.